**Reporting a malfunctioning Anthropic crawler**

When a site owner suspects that ClaudeBot, Claude-User or Claude-SearchBot is malfunctioning, or simply has a question about these Anthropic bots, the sender's address matters. Verifying a report is difficult for Anthropic unless that address includes the domain in question. The owner should therefore use an address containing the affected domain and reach out to Anthropic by email.